Halfway through the fiscal year, an engineering director finds that his team needs more room on its data platform. A new budget request would be slow, yet his company has already committed spending to Anthropic.

Claude Marketplace addresses this case. It lets a company with an Anthropic commitment put part of that commitment toward partner tools its teams already rely on, such as Snowflake for storing and analyzing data or Vercel for running apps. Since the money comes from the existing commitment, no new budget request is needed.

Access had a condition. As of Anthropic's September 23, 2026 article, using a commitment this way was in limited preview. A customer with a commitment had to talk to its account team or submit a request to see whether it was eligible, so that is the director's first step.